# Reading a Claude Model Comparison, Column by Column

A comparison of Claude models packs several conventions into short cells. This passage unpacks them using the current lineup.

| Model | Price / MTok | Thinking | Default effort |
| :-- | :-- | :-- | :-- |
| Claude Fable 5.2 | $8 / $40 | Adaptive (always on) | `high` |
| Claude Opus 5.6 | $4 / $20 | Adaptive (always on) | `medium` |
| Claude Sonnet 5.6 | $2 / $10 | Adaptive (always on) | `medium` |
| Claude Haiku 5.5 | From $0.10 / $0.50 | Adaptive | `medium` |

**Price.** The pair is the base input price and the base output price per million tokens. The Haiku 5.5 figure is a starting price.

**Thinking.** "Adaptive" means that the model chooses how much to think, guided by effort. Haiku 5.5 is the one current model without the "always on" qualifier. The older alternative, extended thinking, is the manual `budget_tokens` mode found on earlier models. The legacy Claude Sonnet 4.6 shows the transition: it supports adaptive thinking, and its extended mode is deprecated.

**Default effort.** This is the value that the effort parameter takes by default on the Claude API. Claude Sonnet 4.6 shares `high` with Fable 5.2. A model that has no value in this column does not support the effort parameter.

**Context and output.** These columns are omitted above because all four rows are the same: 1M tokens of context and 128K tokens of max output on the synchronous Messages API. A token count is not a word count, however. One million tokens covers roughly 555k words, or 2.5M Unicode characters, on the current tokenizer that arrived with Claude Opus 4.7, against about 750k words on models before it. A span of 200k tokens is roughly 150k words.